**Troubleshooting `GET /v1/organizations/analytics/cost`**

These entries cover Get Cost By Dimension, a beta Claude API endpoint (header `anthropic-beta: analytics-usage-cost-2026-08-24`) that accepts an Admin API key or a key with the `read:analytics` scope.

**A 400 error appears after adding `organization_ids[]`.** Check whether one of the named child organizations has HIPAA readiness enabled. A parent's report leaves such children out, and naming one is an error. The filter also requires an API key created at the parent organization level.

**An organization ID matches nothing.** An organization UUID or `org_` ID that is not a child of the parent matches no usage. Drop the filter and send `group_by[]=organization_id` to see which children have cost.

**An RBAC group's total omits a current member's earlier usage.** `rbac_group_ids[]` evaluates membership on the UTC day the usage occurred, so usage from days before the person joined a listed group is excluded. Usage without any group attribution is excluded too. Both `rbac_group_...` IDs and bare UUIDs are accepted.

**`us` plus `global` falls short of the overall total.** Rows with an unset inference region match neither value. Add `inference_geos[]=not_available`, or inspect all regions with `group_by[]=inference_geo`.

**`data` holds more rows than `limit`.** This is expected when `group_by[]` has `cost_type` or `token_type`, because their fan-out rows are not counted against the page size. If only 20 rows come back, that is the default; `limit` can be raised to 1000.

**The returned period differs from the one requested.** Without `time_bucket_width`, the report covers whole hours: `starting_at` and `ending_at` are both rounded down, so 14:35 becomes 14:00.